**Questions and answers: API reference docs and the GitBook plugin for Claude**

*What is the GitBook plugin?*
It is a Claude Marketplace plugin, found at claude.com/marketplace/plugins/gitbook. The listing describes it as follows: "Comprehensive skill for GitBook documentation — create, manage, and author GitBook sites end-to-end via the GitBook MCP, REST API and Git Sync, plus OpenAPI reference docs and integrations."

*Does it cover API reference documentation?*
Yes. OpenAPI reference docs are named in that description, and one skill, write-openapi, is devoted to them.

*What does write-openapi do?*
It has four stated jobs for OpenAPI/Swagger API reference documentation in GitBook: authoring, configuring, structuring and troubleshooting.

*When does write-openapi apply?*
The skill is meant for tasks that involve a GitBook OpenAPI block or `{% openapi %}` block.

*How does it differ from write-docs?*
The write-docs skill is meant for creating or editing a GitBook markdown page, and it writes, edits and formats documentation pages in Git-synced repos, IDEs or any text editor. The write-openapi skill is the one aimed at OpenAPI/Swagger reference material.

*What else comes with the plugin?*
There are seven skills in total. Besides write-openapi and write-docs, they are build-integration, configure-site, cr-create, cr-review and document-code-change. The plugin also includes the Gitbook connector, whose address is mcp.gitbook.com.